# Sector profiles: deal teams and portfolio teams using Claude

Anthropic's guide "Claude for the financial industry" describes how two groups use Claude for document production. Its examples are illustrative, not exhaustive.

## Investment banking and private equity

These teams spend most of their time on documents that must be built fast and are reviewed by senior bankers. Anthropic says Claude speeds up the drafting, which saves analysts hours and reduces deal cycle times. The listed uses are pitch book drafting, comps tables and valuations support, CIM / teaser creation, and the build and analysis of LBO (leveraged buyout) models.

## Wealth and asset management

Portfolio managers and client-facing teams need to turn positions, performance and research into material a client can read. In Anthropic's account, Claude handles the document production so the portfolio manager can spend time on judgment calls. It can also enable higher AUM (assets under management) per advisor, reduced reporting time and lower recon (reconciliation) error rates. The listed uses are portfolio reporting and investment committee memos, LBO model build and review, performance decks, and month-end close and reconciliation support.

## Where a pilot would begin

The same guide's Claude adoption roadmap advises piloting on work that is document-heavy and standard in shape. For front-office teams, that might be the first draft of a pitch book section, a research note or a credit memo. It warns against piloting Claude on novel or high-stakes work.